No existing Claude usage dashboard lost support on October 29, 2026, although several of the interfaces behind such dashboards were relabeled legacy. The label covered the Usage and Cost API and, in the Claude Enterprise Analytics API, `user_cost_report`, `user_usage_report`, `cost_report`, and `usage_report`. Teams choosing to move had two guides, "Migrate from the Usage and Cost API" and "Migrate from the Claude Enterprise usage and cost reports". The newcomer that day, in beta, was the Usage and Cost Analytics API.